Sofia, who markets a small tea brand, knows she wants her ordering app to look "clean and modern" and has typed just that into the plan. The `aesthetic_guidelines` part of `BUILD_PLAN_TEMPLATE.md`, from the archived repository anthropics/riv2025-long-horizon-coding-agent-demo, advises replacing such words with hex values and pixel sizes. The template's reason is that the demo's agent follows exact specifications better than vague descriptions like "modern" or "clean".

The visual design system it asks for covers a color palette (primary, background, text and status colors with hex values), typography (font families, sizes, line heights), a spacing scale, and border radii and shadows. It continues with component styling (buttons, inputs, cards, modals, badges), animation and transition guidelines, icon style, and accessibility requirements: contrast ratios, keyboard navigation and ARIA.